A commercial team preparing for a client meeting, an internal strategic team profiling an acquisition target, a banker who needs a company profile in transaction context, and a buy-side or sell-side analyst who wants an investment thesis snapshot each need a different company document. These uses map to the audience types Sales / Business Development, Corporate Development, Investment Banking / M&A and Equity Research. All four are supported by Tearsheets, a skill in the S&P Global Plugin.